The Zoom Team Chat API is the user-level messaging API for Zoom Team Chat. It lets an application send messages as an authenticated user, and those messages appear in Team Chat as if the user had sent them manually. One example in the Zoom Plugin's API Selection Guide is a task reminder, "Reminder: Team meeting in 15 minutes", which shows up as coming from the user rather than from a bot.